**I listed a plugin's versions through the Plugins API and now I need the latest one. Do I have to sort by `created_at` myself?**

No sorting is needed. List Plugin Versions (`GET /v1/organizations/plugins/{plugin_id}/versions`) in Anthropic's Plugins API returns versions newest first, and the first item of the first page is the same version that the Plugin's `latest_version_id` field refers to. In practice, call the endpoint without a `page` token and read `data[0]`. This holds for the first page only: the first item on a later page is just an older version. The Plugins API is limited to Claude Enterprise organizations that do not have HIPAA readiness enabled.